**Q: I'm new to Claude Approvals. How do I say "two people approve, and one of them must be on the payments team"?**

Write `seats` in the rule's `verdict` as a list of sets. Each set has `count`, the number of accounts it requires (`1` to `16`), and `from`, a people list naming the accounts that count.

```yaml
# in .claude/approvals.yml, on a rule
    verdict:
      claude: comments
      seats:
        - { count: 2, from: humans }
        - { count: 1, from: acme/payments }
```

Every set has to reach its count. One person can count in several sets, so a payments team member fills the second set and also one place in the first, for two people in total. The plain form `seats: N` is short for `seats: [{ count: N, from: humans }]`.